A criterion in a hillclimb eval may need more than a number: every rep's score comes with an `explanation`. The hillclimb/v2 schema for `state.json` has a metric type for exactly this. The score is a float, and with `scale` omitted its raw range is taken to top out at 10. To select the type, give the `Metric` object a `kind` of `"judge"`.

```json
{ "id": "reasoning", "kind": "judge" }
```